**Q: I read that Claude decides per request whether to think, so I planned for plenty of replies without thinking. Does that plan hold for Claude Fable 5.2 if I push effort up?**

Not at the upper levels. At `high` effort and higher, Claude Fable 5.2 (`claude-fable-5-2`) thinks before almost every reply. What you read is still true in general: with adaptive thinking, Claude determines for each request whether to think. Effort, however, sets how many tokens Claude spends on the whole response, and that includes how often it thinks. Note the word "almost": an occasional Claude Fable 5.2 reply can still arrive without thinking, so your code should accept that case.